An IT administrator at a community college has a server reachable only by its IP address over plain HTTP. A colleague asks whether Zoom can send event notifications to it as it stands.

It cannot, according to the webhook server example in the partner-built Zoom plugin, which lists five requirements for a deployed Zoom webhook endpoint:

1. **HTTPS**: Zoom only sends to HTTPS endpoints.
2. **Public URL**: the endpoint must be publicly accessible.
3. **TLS 1.2+**: the certificate must be valid and come from a Certificate Authority (CA).
4. **FQDN**: the address must be a fully qualified domain name, not an IP address.
5. **Response time**: the server must respond within 3 seconds.

The administrator therefore needs a domain name and a CA-issued certificate served over TLS 1.2 or later, and has to confirm that the URL is publicly reachable and answers within the 3-second limit.